Long report requests fail partway through at a commercial laundry service, always near the same elapsed time. Claude reaches the route-planning tools through a company forward proxy, a relay for outbound traffic that does not decrypt anything but closes sessions after a fixed period.

The time limit is the first suspect. In a Claude Enterprise MCP tunnel, the tunnel client holds long-lived connections to `elm.relay.anthropic.com` and `maple.relay.anthropic.com`, and closing one ends the calls running on it.

For any forward proxy, whether or not it intercepts TLS, the developer asks the network team for two things: allow the stack's connections to Anthropic, and set no time or size limit on the tunnel client's connections. Only those Anthropic connections use the forward proxy. Traffic from `mcp-proxy` to the MCP servers, and registry traffic, do not go through it.